Six advertising tasks each have a named skill in one Claude plugin: budget pacing has ad-budget-pacing, copywriting has ad-copy-writer, finding wasted money has ad-waste-finder, explaining a decline has ads-drop-diagnosis, reporting has ads-results-recap, and multi-account triage has agency-weekly-check. The Paidsync connector is included alongside them. These items appear under "What's included" on the marketplace page for PaidSync.ai's Google Ads and Meta Ads Skills.